`--ignore-not-found` appears in the first of two commands that recreate the setup token Secret for a Helm install of a Claude Enterprise MCP tunnel, during replacement of a setup-created certificate authority (CA). After that delete, a subshell prompts for the token and creates `tunnel-setup` only if the token is non-empty.

```bash
kubectl -n mcp-tunnel delete secret tunnel-setup --ignore-not-found
(
  printf 'Setup token: '; read -rs TOKEN; echo
  [ -n "$TOKEN" ] && printf %s "$TOKEN" |
    kubectl -n mcp-tunnel create secret generic tunnel-setup \
      --from-file=setup-token=/dev/stdin
)
```

`kubectl` prints `secret/tunnel-setup created`. Use your install's name if it isn't `mcp-tunnel`.